A grayed-out skill in a colleague's Claude skills list is one that was shared with them and not yet enabled; on Enterprise plans, a skill sent directly to a person sometimes arrives turned on instead. To put your own skill there on a Team or Enterprise plan, choose recipients by name or email, or, on Enterprise with the Share with groups toggle on, select an existing group. You begin at the three-dot menu (...) beside the skill, select "Share," and confirm by clicking "Share."